**Questions and Answers on the Trimble SketchUp Connector for Claude**

*What does the connector do?*
It turns a conversation with Claude into a 3D model. The Claude marketplace lists it under the name Trimble SketchUp, for creating and iterating 3D models that are meant for use in SketchUp.

*Does a user need to know 3D modeling first?*
According to the Trimble SketchUp listing, no modeling experience is required to get started.

*Is a written prompt the only way to request a model?*
No. After the connector has been set up, a user can ask Claude to create a SketchUp model from text prompts, images or other inputs.

*Where can a generated model be viewed?*
A model can be previewed in Claude. It can also be opened in SketchUp, where the user can evaluate it, iterate on it or modify it manually.

*Is the first model the final one?*
It does not have to be. Users can iterate with both Claude and SketchUp, refining versions of the model as desired.

*Can a person still edit the model directly?*
Yes. Manual modification is one of the things a user can do after opening the model in SketchUp.

*Which tools does the connector provide?*
There are three: `build_model`, `get_docs` and `save_model`.